**Q: What git and release chores can Claude Code take off my plate?**

Several, each from a plain prompt. Claude Code can resolve merge conflicts and explain its choices, commit with a generated message, draft release notes by comparing two versions, and write a GitHub Actions workflow. These four prompts cover those tasks in order:

```text
resolve the merge conflicts in this branch and explain what you kept from each side
```

```text
commit these changes with a message that summarizes what I did
```

```text
compare v2.3.0 to v2.4.0 and draft release notes grouped by feature, fix, and breaking change
```

```text
write a GitHub Actions workflow that runs the tests and deploys to staging on every push to main
```

Swap in your own version numbers and branch names before sending.